Priya leads a small backend team whose pull requests sit for days waiting on a reviewer, then stall again on failing checks. She wants something that handles the routine steps on GitHub and wonders whether her company's plan covers it.

Claude Ship fits this need. It is a set of three agents for GitHub pull requests: Code Review looks for issues such as logic errors and security vulnerabilities, PR Steward works on feedback and failing checks, and Claude Approvals checks a pull request against a policy the team writes. Claude Ship is for organizations on Team and Enterprise plans, so Priya first confirms her company has one of those. Organizations with Zero Data Retention enabled, the HIPAA configuration applied, or customer-managed encryption keys can't use the agents. Setup happens in **Organization settings > Claude Ship** and needs an Owner role or the Claude Ship Admin permission.